Two engineering departments at Priya's company share one Claude apps gateway, and finance wants each department's model usage to land in that department's own cloud account. Priya had started planning a second gateway deployment, one for each department.

One gateway is enough. In `gateway.yaml`, the file that configures the Claude apps gateway, an upstream is a destination for inference requests. Priya lists one upstream per team, points each at that team's AWS account or Google Cloud project, and gives each a `groups` list naming identity provider (IdP) groups, such as `groups: [payments-eng]`.

Only developers in a listed IdP group reach that upstream. The restriction holds on the first try and also on failover, when the gateway moves on from an upstream that failed, so another team's overflow never spills into the account. The `groups` key needs Claude Code v2.1.314 or later on every gateway replica.